Two clinics send Amara the same setup question on the same morning. One signed up five weeks ago, and the other has worked with her company for two years. A single pasted reply seems wrong for both.

Anthropic's customer-support plugin handles this in its `/draft-response` skill, which adjusts tone by relationship stage, meaning where the customer stands with the company. A new customer is one at 0-3 months. That customer gets a more formal, professional tone, extra context and explanation that doesn't assume knowledge, and proactive offers of help and resources. The aim is to build trust through reliability and responsiveness.

An established customer is one at 3+ months. The tone there is warm and collaborative, more direct and efficient, and it shows awareness of the customer's goals and priorities. It can also reference shared history and previous conversations.